# Briefing: Anthropic Sandbox Runtime on a Windows Machine with Several Users

The Windows (alpha) sandbox of Anthropic Sandbox Runtime (`srt`) has a single sandbox account and group per machine, and this shapes what users of a shared computer can expect.

**Writes are separated by root.** Sandboxed processes run under a write-restricted token that limits writing to the session's `filesystem.allowWrite` roots, the sandbox account's own profile, and locations writable by `Everyone`. The token's restricting SIDs are `Everyone`, `RESTRICTED`, the sandbox account, and one identifier per root. Write grants on roots are kept between sessions, and only a session given a root carries its identifier, so one project's session cannot write another project's kept root.

**Reads are not separated.** The token leaves reads unaffected. Until a kept grant is removed, every sandboxed session can read that root, including sessions that other users of the computer start. Those sessions cannot write it.

**Grants can be listed and removed.** `srt-win user status` shows the kept grants. `srt-win acl forget <root>`, `srt-win acl forget --all` and `windows-uninstall` remove them. When a root cannot be located any more, `srt-win acl forget --all --force` drops the record and reports it.

**The ordinary token is unavailable through the library.** It passes `--write-restricted-token` to `srt-win exec` on every call, no setting changes this, and failures are reported with no retry under another token. A direct `srt-win` call that omits the flag is refused while a kept grant exists or its absence cannot be established.

**Machine-wide deployments skip the profile grant.** The grant that makes a user's tool directories readable is applied only when the installing process runs as the person using the session. An install run as a service account, as another account on someone's desktop, or where the session's owner is undeterminable applies none and explains why in `profileGrant.reason`. That person then runs the install or `srt-win profile grant` as themselves.